# Choosing When to Archive Zoom Cloud Recordings: A Decision Guide

Zoom cloud recordings do not stay available indefinitely. The Recording & Transcription guide in the partner-built Zoom plugin for Claude (in the GitHub repository anthropics/knowledge-work-plugins) says that recordings auto-delete based on account settings, with a range of 30-120 days. It advises downloading and archiving each recording before it expires, and it offers two options for doing so.

**Choose option 1 to archive each recording as it is announced.** A webhook is an HTTP request that Zoom sends to your endpoint when an event occurs. With this option the download starts immediately when the `recording.completed` event arrives, and the handler passes the event's payload to an archiving function:

```javascript
app.post('/webhook', async (req, res) => {
  if (req.body.event === 'recording.completed') {
    await archiveRecording(req.body.payload);
  }
});
```

**Choose option 2 to archive in batches on a schedule.** Here a function named `downloadPendingRecordings` lists recordings from the last 7 days and skips any meeting whose `meeting.uuid` has already been archived:

```javascript
for (const meeting of response.data.meetings) {
  if (!isArchived(meeting.uuid)) {
    await archiveRecording(meeting);
  }
}
```

A scheduler runs the function daily:

```javascript
cron.schedule('0 0 * * *', downloadPendingRecordings);
```

The two options differ in their trigger and their input. The webhook handler is started by an event from Zoom and hands `req.body.payload` to `archiveRecording`. The batch job is started by the clock and hands over one `meeting` object at a time. Both rely on `archiveRecording`, and the batch job also relies on `isArchived`; the guide calls these functions without defining them, so the developer supplies them.